**A fork's window for new `system`, `tools` or fixed fields**

A fork, made with `thread.fork()` in the Claude SDK's message thread helper (beta, header `message-threads-2026-08-12`), can be updated with different `system`, `tools` or fixed-field values up until its first turn. That first turn is a new create request.

```python
branch = thread.fork()
branch.update(...)  # before the fork's first turn
```

One case needs another route. Forks retain thinking blocks, so on a model with preserved thinking, change `system` or `tools` by starting from `thread.params` with the thinking blocks left out.